The `allowed-tools` field in the frontmatter of `.claude/commands/review-pr.md`, the pull request review command in anthropics/claude-cookbooks, lists eleven entries:

```
allowed-tools: Bash(gh pr checkout:*), Bash(gh pr diff:*), Bash(gh pr view:*), Bash(gh pr review:*), Bash(git diff:*), Bash(git log:*), Task, Read, Glob, Grep, AskUserQuestion
```

Six of them are Bash patterns. Four cover `gh pr` subcommands (checkout, diff, view and review) and two cover `git` subcommands (diff and log). The other five entries are the tools `Task`, `Read`, `Glob`, `Grep` and `AskUserQuestion`.